**Default and floor for the gap between memory syncs**

*What's the out-of-the-box spacing between syncs on an `EnvironmentWorker`, and how low may I set it? I'm on TypeScript.*

The default is 15 seconds and the minimum is 5 seconds. On a self-hosted Claude Managed Agents worker (memory stores are in beta), this value is the shortest time allowed between two memory syncs while a session runs. It is not a schedule, because the worker only checks it after tool calls in the sandbox.

In TypeScript the option is `memorySyncIntervalMs`, and ten seconds is written `10_000`. Python names it `memory_sync_interval` and takes `10` for the same duration. Go uses `MemorySyncInterval` with `10 * time.Second`.